`Anthropic::BedrockMantleClient.new` returns a Ruby SDK client bound to Claude in Amazon Bedrock, which serves the Messages API on the `bedrock-mantle` endpoint. It becomes available after `require "anthropic"` and accepts the AWS region through the `aws_region:` keyword. On that client, `messages.create` takes `model`, `max_tokens` and `messages`. The snippet sends a greeting to Claude Opus 5.5:

```ruby
require "anthropic"

client = Anthropic::BedrockMantleClient.new(aws_region: "us-east-1")

message = client.messages.create(
  model: "anthropic.claude-opus-5-5",
  max_tokens: 1024,
  messages: [{role: "user", content: "Hello, Claude"}]
)
```